**We have shared Windows workstations where several people stay signed in. Any risk in enabling Claude Desktop's auto-restart after we install updates?**

There are two risks. The automatic restart, turned on by setting `installedUpdateEnforcementEnabled` to `true` in a third-party (3P) deployment with `disableAutoUpdates` set, closes Claude Desktop and switches it to the newest version on the device. On Windows it covers installs from the `.msix` package.

First, on a computer that other people use, that switch can end the tasks of anyone else signed in to it. Second, the newest version on the device can be one that was installed for someone else. Plan for both if the configuration that turns on the restart reaches these shared machines.